**`session.status_idle` and webhooks under async tools**

`session.status_idle` events and webhooks make poor triggers for running tools once a Claude Managed Agents (beta) session has async tools enabled. The agent's other work keeps the session in the `running` state, so neither signal is sure to arrive for a given call. An idle event that does arrive may name a call that the client has already begun. The dependable trigger is the call's own event on an open stream, such as `agent.custom_tool_use`, with each call executed exactly once.